**MCP server precedence in Claude Code**

MCP servers, which connect Claude to external services and tools, follow a three-step ranking in Claude Code when several have the same name and your organization hasn't deployed one through managed settings. Only one applies, chosen in this order:

1. The server you added for yourself in this project.
2. The project's shared server.
3. The server you added for all your projects.